Scanning an entire repository, scanning a set of changes, and patching confirmed vulnerabilities are three tasks that share one entry point in Claude Code. They correspond to the options Scan Codebase, Scan Changes and Suggest Patches, and the user chooses among them after typing this command:

```
/claude-security
```

That command belongs to the Claude Security plugin, a beta plugin that has to be installed first.